`RUN_FULL_EVAL=1` is the environment setting that makes the evaluation cell in the Claude Cookbook notebook "Content policy enforcement with Claude" process every labeled sample, producing the full 22-sample table. Without it, the cell runs 2 samples per domain to keep the notebook cheap to execute. Running `evaluation/run_eval.py` is the other way to get the full table.

```python
import os
FULL = os.environ.get("RUN_FULL_EVAL") == "1"
PER_DOMAIN = None if FULL else 2
```